**Schema proposal: a table for stored batch results**

We want to keep the output of each Claude API Message Batch (a group of Messages requests processed asynchronously by the Message Batches API) in a database. The columns below follow from what the platform returns.

The results arrive in `.jsonl` format. Every line is a valid JSON object for one request and holds a `custom_id` and a `result`, so one line becomes one row.

| Column | Filled from | Reason |
| --- | --- | --- |
| batch | the batch's `id` | Groups the rows of one job. |
| request | `custom_id` | Joins a row to the request we sent. |
| outcome | `result.type` | Takes one of four values. |
| message | `result.message` | Comes with `succeeded` results. |
| error | `result.error` | Holds the standard API error shape. |

**No join on line number.** Results might not follow submission order, so `my-second-request` can precede `my-first-request` in the file. The `custom_id` is the link to rely on.

**Four outcomes.** Once processing has ended, each request has a result of type `succeeded`, `errored`, `canceled` or `expired`. A `succeeded` result means that the request worked and includes the message. The other three types are not billed, so the outcome column also separates unbilled rows in cost reports.

**Nullable message.** An `errored` request produced no message at all. Invalid requests and internal server errors are among the possible causes, and the error column keeps the details for diagnosis.

**Parser version.** A batch's results use the API version of the request that created the batch. The loader should record that version alongside the batch and parse stored rows against it.